A recipe-planning app is licensed to several grocery chains and calls Claude through Vertex AI. Its developer wants Claude traffic attributed chain by chain, and needs to know where the list of customers should be registered.

The feature is user profiles, one record per end customer, each with a `uprof_` ID that is sent with that customer's requests. Vertex AI has no `/v1/user_profiles` endpoints, and neither do Amazon Bedrock and Microsoft Foundry, so the profiles live elsewhere. The available homes depend on where the requests are served:

- Amazon Bedrock or Vertex AI: a Claude API organization, or an organization on Claude Platform on AWS.
- Microsoft Foundry: a Claude API organization.

This developer can choose either option. He calls `POST /v1/user_profiles` in that organization once per grocery chain and links his Google Cloud project to the organization before any Vertex AI request carries an ID.